**Usage meter and speaker label tokens in Claude Code themes**

`rate_limit_fill` colors the filled portion of the usage meter in Claude Code's `/usage` view, and `rate_limit_empty` colors the unfilled portion. `briefLabelYou` sets the color of the `You` label on your messages, and `briefLabelClaude` sets the color of the `Claude` label on assistant messages. These custom theme tokens are keys in `overrides` within a JSON file in `~/.claude/themes/`:

```json
{
  "base": "dark",
  "overrides": {
    "rate_limit_fill": "#a78bfa",
    "rate_limit_empty": "#374151",
    "briefLabelYou": "#38bdf8",
    "briefLabelClaude": "#fb923c"
  }
}
```